Running out of iterations does not end a Claude turn that uses server tools. The API's server-side sampling loop allows 10 iterations per request by default, and a turn that needs more comes back unfinished. An application picks it up by appending the returned content, unmodified, as an assistant message and resending, along with the container ID whenever the response carried a `container`. The Messages API marks this state by setting `stop_reason` to `pause_turn`. The steps differ when the request enables the Resumable Messages beta, which relies on a resumption token.

```python
messages.append({"role": "assistant", "content": response.content})
continuation = client.messages.create(
    model="claude-opus-5-6",
    max_tokens=4096,
    messages=messages,
    tools=[{"type": "web_search_20250305", "name": "web_search"}],
)
```